Arriving second or third doesn't exempt a tool result from validation. When a Claude Messages API request with async tools is rejected over a follow-up `tool_result` for a call that was already answered with `status: "running"`, the cause may be one of the general result errors rather than a matter of ordering. Most of those checks, though not all, also cover such follow-ups, which are called late results.